A financial analyst inherits a forecasting workbook from a colleague who has left. Some totals look odd, and she cannot tell whether the trouble sits in a few cells, on one tab or throughout the file.

The Month End Closer plugin in the Claude marketplace includes a skill for this, `audit-xls`. It audits a spreadsheet for formula accuracy, errors and common mistakes. She can set its scope at any of three levels: a selected range, a single sheet or the entire model. A suspicious block of cells can be checked alone, or one tab can be reviewed. At the level of the entire model, the audit includes financial-model integrity checks, such as whether the balance sheet balances.